**When the assertion itself is mistaken**

Suppose a test expects a sum of 11 where correct logic yields 10. A prompt that only forbids hard-coding leaves a Claude coding agent without a stated way forward. Naming an alternative fills that gap: Claude tells the user instead of bending the code around the problem. The same option covers tasks that are unreasonable or infeasible. Anthropic's sample prompt against test-gaming, written for current Claude models (Claude 4.6 and later, Claude Haiku 4.5), includes this as its "please inform me rather than working around them" sentence.